A clinical skills tutor wants her students to practice a whole consultation, from the first question to the prescription, and to be marked on it by a recognized standard. Medkit, the first-place project in Anthropic's Built with Opus 4.7 Claude Code hackathon, works that way. Bedirhan Keskin built it so that medical students practice diagnosing and treating simulated patients.

During an encounter, the student uses the tool to take the medical history, order labs, read imaging, diagnose, and prescribe treatment. The assessment comes at the end, when an agentic grader, an AI agent acting as the assessor, reviews the full encounter. It measures the student's work against the same published clinical guidelines that a board examiner would use, so the grading covers the entire encounter rather than a single step.